A Claude Messages API response may begin with a server tool result, such as `web_search_tool_result`, whose call appeared in the previous response. This happens after Claude directly requested the server tool in parallel with a client tool that your code runs. The API left the server call waiting, attached your client results to the still-open turn, ran the call, and continued. Sending the client `tool_result` blocks for that mixed `tool_use` response is what sets the sequence in motion.